Breaking skill usage out per member, per RBAC group or per product surface adds fields to the rows that the Claude API's Get Skill Usage endpoint returns to Claude Enterprise organizations (`read:analytics` scope required). A dimension's field shows up only if the request named it in `group_by[]`: members in `user_id`, surfaces in `product`, groups in `rbac_group_id`. Grouping by RBAC group looks like this:

```
group_by[]=rbac_group_id
```

Such rows can sum above organization totals, because a user is attributed to every group held during each covered UTC day. Where name resolution is available, the group's display name appears in `rbac_group_name`.